# Decision Guide: Should an MCP Client Call `server/discover` First?

Under Model Context Protocol (MCP) revision `2026-07-28`, servers MUST implement `server/discover`, while clients are not required to call it. The choice depends on what the client needs to know and on which servers it will meet. Modern servers (revision `2026-07-28` and later) use per-request metadata, and legacy servers (`2025-11-25` and earlier) establish a session with an `initialize` handshake.

**You want the supported versions before doing anything else.** Call `server/discover`. A client MAY send it ahead of all other requests to learn the server's supported versions up front.

**You would rather send the real request immediately.** Invoke any RPC inline and be ready for `UnsupportedProtocolVersionError`, which arrives if your preferred version is not supported. The client SHOULD then select a mutually supported version from the error's `supported` list and retry, or show the user an error if nothing compatible is listed.

**You must work with both modern and legacy servers over stdio.** Here `server/discover` serves as the probe for the server's era. Send it, and fall back on any error that is not a recognized modern error.

**You must work with both kinds of servers over Streamable HTTP.** Detection works differently on this transport: attempt a modern request, and inspect the body of a `400 Bad Request` before falling back.

On either transport, a recognized modern JSON-RPC error such as `UnsupportedProtocolVersionError` means the server is modern, so retry with a supported version and do not fall back. Anything else identifies a legacy server.